The Black Diamond plugin for Claude, which provides client, portfolio, and performance data for advisors, lists six tools on its Claude marketplace page. Every tool name begins with the prefix `blackdiamond_`. In the order shown on the page, the tools are:

- `blackdiamond_ask_data_warehouse`
- `blackdiamond_get_navigation_links`
- `blackdiamond_get_user_context`
- `blackdiamond_invoke_tool`
- `blackdiamond_search_help_documentation`
- `blackdiamond_search_tools`